An engineering manager has seen a clickable diagram of one codebase and wonders whether the same approach suits her other teams, who work on quite different systems.

That diagram came from the code-map template in Anthropic's Playground plugin. A code map playground is a self-contained HTML file that draws components and connections on an SVG canvas, lets users click a component to comment, and turns the comments into a prompt to copy into Claude. The template lists seven example topics:

1. Codebase architecture explorer
2. Microservices map
3. React component tree
4. API architecture
5. Agent system
6. Data pipeline
7. Plugin/extension architecture

She checks each team's work against the list. The group running many small services matches the microservices map, the analytics group matches the data pipeline, and the front-end group matches the React component tree.